**The connection ID across repeat approvals (Linked billing on Claude Platform, beta)**

A connection ID identifies the link between a customer's Claude organization and one of your user profiles in Linked billing (beta). Whether it lasts through another approval is a matter of scopes. If the connection holds `billing:attribution` and the customer approves that scope again, the code exchange returns the ID you already have plus a new access token, which you store. If the customer approves other scopes, the earlier connection and its OAuth tokens end, and you store the new ID and new OAuth tokens.